# Symptom table: unexpected results from Claude Enterprise invite, group and role calls

Four results from the Admin API for Claude Enterprise organizations are easy to misread. In the table, a group is the object that links members to custom roles, and its `role_ids` field holds the IDs of the custom roles attached to it.

| What you see | Where | What it means |
| --- | --- | --- |
| 400 | `POST /v1/organizations/invites` | On a plan with a finite seat pool, one cause is that no seat is free. |
| 404 | `GET /v1/organizations/rbac_roles/{rbac_role_id}` | The role may belong to a different organization under your parent organization. |
| 429 Too Many Requests | Any endpoint | A rate limit was exceeded. |
| `"role_ids": null` | A group read | Role data was temporarily unavailable. |

**The 400.** The API never buys a seat for you. It also accepts no seat or tier parameter: when seats remain, it takes one from the lowest tier that has availability, so there is no way to request a different tier in the call.

**The 404.** Groups are shared across the parent organization, while every organization keeps its own role catalog. A group you can read may therefore list a role ID that your key cannot resolve into a name and permissions.

**The 429.** Work out which allowance ran dry. Invite creation has 1,200 requests per hour to itself. The other Admin API endpoints share 100 requests per minute for each organization, so resolving a long list of role IDs competes with every other job running against that organization.

**The `null`.** An empty array, `[]`, says the group has no roles. `null` says nothing about its roles at all. Repeat the request before recording the group as having none.